BigLaw Bench is Harvey's benchmark for real-world legal work. When Harvey ran Claude Opus 4.6 through it during early access, before the model's public launch, the result came back at 90.2%. Anthropic's February 9, 2026 article reported that this made Claude Opus 4.6 the first Anthropic model to break 90% on that benchmark, and that 40% of tasks received perfect scores.